An unsent draft appearing in Outlook confirms that Claude can carry out a write action in Microsoft 365. The prompt that produces it is "Draft an email to myself, but don't send it." Should no draft appear, or should Claude fail to find a document you know is in SharePoint, Team and Enterprise organizations should review the Microsoft permissions their tenant approved. The draft test applies only when write tools, the ones that change content, are on in Claude's Microsoft 365 connector.